Before every release, a QA tester clicks through the signup form of her company's web application by hand. A recorded click sequence once replaced her, but it carried on blindly whenever the page looked different.

Computer Use suits this kind of testing because Claude sees the result of each step. When it tests a web application, it issues tool calls with actions such as "screenshot", "left_click" and "type", and each call returns a screenshot. After a click on a field or some typed text, Claude gets immediate visual feedback on the current state of the interface.

That constant feedback loop lets the agent understand what is happening and adjust its next action accordingly. For the tester, the difference from her recording is that the next step is chosen from the latest image of the form rather than from a fixed sequence.